An offensive security firm's platform engineer hears from a peer at another company that fixed keys are fine until mid-December as long as they are swapped weekly. He plans to launch his team's attack-simulation tooling on the same basis.

His peer is describing Defense Access in Anthropic's Cyber Verification Program, which has a Cutoff Date of December 15, 2026 and an interim API key allowance. The Red Team Access requirements state neither. Under Red Team Access, all Approved Users (the people approved under the grant) and all workloads must authenticate with short-lived credentials issued and managed by the native identity service of each deployment platform used: Anthropic's first-party API and Console, Google Vertex, Amazon Bedrock, or Azure AI Foundry. The engineer should build the tooling on short-lived credentials from the start.